**Choosing one paragraph out of six by distance**

Suppose a corpus has six short texts on topics such as rivers, photosynthesis and Shakespeare, and a question has to be matched to the best one. The method shown in Claude Platform's embeddings quickstart treats relevance as closeness between vectors. Voyage AI's `voyage-4` converts all six texts into embeddings, the same `voyage-4` converts the question, and the text whose vector lies nearest to the question's vector is returned. That final step is a nearest neighbor search, and the overall technique is semantic search, or retrieval, in vector space.